**Q: What does the claude-for-manufacturing Quality Register page display when nobody's been named to own an NCR, or when the investigation hasn't started?**

A null `owner` reads *unassigned*, and null investigation fields read *not yet investigated*. The quality register record contract in the claude-for-manufacturing plugin adds that the reader of the row never fills the owner in. `owner` holds the person named as owner of the nonconformance report (NCR) in the run, and it is never guessed. The investigation fields are the four that the `root-cause-capa` skill adds from the 8D it drafts: `eight_d_step`, `leading_cause`, `supplier_caused` and `effectiveness_check_due`.